**I'm new to Claude Managed Agents on Amazon Bedrock. What sorts of things can I actually put in the tools list when I create an agent?**

The `tools` array in the beta Create Agent request (`POST /anthropic/v1/agents`) takes four kinds of entry. The built-in agent toolset turns groups of built-in tools on or off. An MCP toolset configures the tools of an MCP server that you define in the same request's `mcp_servers` array, and every server listed there must be referenced by an `mcp_toolset`, or it is rejected. A custom tool is one that your API client runs in place of the agent. The memory toolset, `memory_toolset_20261030`, lets the agent read and write the memory stores attached to its session. On Amazon Bedrock, a `configs` entry naming `web_fetch` or `web_search` fails with a 400 error.